**How do I test what my Claude Code mod puts on screen without opening a session?**

*I have tests for my mod's slash commands, but it also draws a pane. Is there a way to render that in `claude plugin test` and poke at it?*

Yes. Inside a test written with the TypeScript kit from `claude-code/testing`, call `$.ui.mount`. It draws one of your mod's render sites, such as a pane, by running your mod's `ui.render` hook, and it hands back a handle. That handle has methods for pressing, typing into and finding the elements the hook drew.

```typescript
// PANE holds what Claude Code would pass to the ui.render hook for this pane
const ui = await $.ui.mount({ ...PANE, surface: 'terminal' })
await ui.press({ key: 'more' })
```

Like other mod tests, this needs no session, sign-in or network.